Farida, a compliance lead at a hospital group, has a list of shortfalls against a new AI rule affecting a clinical tool. She asks whether the same assistant that found them can rewrite the processes and stand in for the specialist firm she usually hires.

The reg-gap-analysis skill in Anthropic's claude-for-legal repository rules out both. On fixes, it says: "It doesn't implement fixes. It plans them." Farida gets a remediation plan with gaps, specific fixes, owners and due dates, and the named owners carry out the work.

Nor does the skill substitute for sector-specific legal counsel where specialized knowledge is required. It names healthcare AI and financial services model risk management as examples of such areas. Since her tool falls under healthcare AI, Farida keeps her specialist counsel involved and can bring them the plan as a draft.